**Either the output or an error string: one Python function, two exits**

A caller running shell commands for Claude's bash tool needs an answer in bounded time: the command's output if it finishes, a message if it doesn't. Handing the work to a single background thread makes that possible, since the caller can wait on the result with a limit, 30 seconds by default. When the limit is hit, the shell's process group is killed and the session restarted. The Python helper with this behavior is `execute_with_timeout`:

```python
import concurrent.futures
import os
import signal


def execute_with_timeout(session, command, timeout=30):
    with concurrent.futures.ThreadPoolExecutor(max_workers=1) as pool:
        future = pool.submit(session.execute_command, command)
        try:
            return future.result(timeout=timeout)
        except concurrent.futures.TimeoutError:
            os.killpg(session.process.pid, signal.SIGKILL)
            session.restart()
            return f"Error: command did not finish within {timeout} seconds"
```